Two requests land on a banking associate's desk on the same morning. One is to help price an upcoming IPO, and the other is to value a startup that has no revenue yet. He wonders whether a peer comparison built with Claude fits both jobs.

According to its own description, the comps-analysis skill in Anthropic's anthropics/financial-services repository fits the first and is a poor match for the second. The skill builds comparable company analyses and lists its best uses as public company valuation (M&A, investment analysis), benchmarking against industry peers, pricing IPOs or funding rounds, identifying over- or under-valued outliers, supporting investment committee presentations and creating sector overview reports. It calls itself not ideal for pre-revenue startups, private companies without comparable public peers, highly diversified conglomerates, distressed or bankrupt companies, and companies with unique business models.